The MCP server for a gardening-advice app isn't written yet, but its developer wants to test the cluster's connection to Claude today.

MCP tunnels on Claude Platform (research preview) can be tested with a minimal Python server:

```python
from mcp.server import MCPServer

mcp = MCPServer("hello-server")


@mcp.tool()
def hello(name: str = "world") -> str:
    """Say hello to someone."""
    return f"Hello, {name}!"


if __name__ == "__main__":
    mcp.run(transport="streamable-http", host="0.0.0.0", port=9000, stateless_http=True)
```

It offers one tool, `hello`, over streamable HTTP. He can run it on the `python:3.13-slim` image after `pip install --quiet mcp`, behind a Kubernetes Service named `hello-mcp` on port 9000 in the `mcp-tunnel` namespace. In the Anthropic Helm chart's `values.yaml`, he adds the route:

```yaml
gateway:
  config:
    routes:
      echo: http://hello-mcp:9000
```